# Who holds the fix? Finding the right person for a blocked cloud link

The admin who links a cloud account in Anthropic's Verification Portal often can't clear an error alone. This directory matches each person to the problem that they can solve.

**AWS admins.** Go to them when an AWS account shows "Couldn't verify access" and the causes that the portal lists don't match. The question is whether a resource control policy prevents principals from outside the AWS organization from assuming roles.

**An Azure subscription owner.** The same message can follow when Anthropic's app got the Reader role by some other route, for example through the Azure portal. Delete that role assignment first. A subscription owner then reruns the second of the two commands that the Verification Portal gives.

**Google Cloud organization admins.** After a "do not belong to a permitted customer" error, they need to let the project grant a role to Anthropic's verifier service account, which the command names. Their policy change can take up to 15 minutes to apply, and the command must be run again. A policy that can allow only whole organizations needs an ID from the Anthropic account team.

**A colleague with a role that can link accounts.** For "Admin access needed", confirm that you're in the organization you want to link from, and open the portal in the right one if not. Click **Try again** if you hold such a role. Otherwise, this colleague links the account.

**An admin of all the organizations linked to yours in the portal.** "You have view-only access here" goes to this person or to Anthropic support. Your page has no **Link account** button, and switching organizations to get one is a mistake, because you can't move the link later.